"Polish and publish" is the third research stage in Anthropic's Claude Science product guide, coming after "Discover and plan" and "Analyze." The guide says that in this stage results become defensible outputs. It names three kinds: figures with provenance, meaning a record of where they came from; methods sections that match the code; and manuscripts edited in place.